Odile runs a small agency and packages her Claude Code plugins into a marketplace, a catalog from which others install plugins. Hoping clients will trust it more, she gives it a name that sounds as if Anthropic had published it. Her first client tries to register it and writes back with an error:

```text
Marketplace name impersonates an official Anthropic/Claude marketplace
```

`claude plugin marketplace add` refuses any name that impersonates an official Anthropic marketplace, so the name is what blocks her client. As the publisher, Odile renames the marketplace in her `marketplace.json` to something that doesn't look official. Anyone who registered it under the old name before the check blocked it can then update the marketplace instead of removing it.